**Failure and Safeguard: How the CrowdStrike Falcon Fusion Plugin Constrains Workflow Authoring**

The CrowdStrike Falcon Fusion plugin in the Claude marketplace turns a natural language prompt into a Falcon Fusion workflow. Its listing claims that the plugin "enforces discipline that prevents common failures." Each rule addresses a different part of the job.

| Area | What the plugin does, according to its listing |
|---|---|
| Skill selection | A skill router hook detects workflow intent and loads the correct skill before Claude starts working. |
| Action IDs | The plugin never uses placeholders or guessed values. |
| Action versions | Every action gets a version constraint. |
| YAML errors | The YAML is validated locally before import. |

The rule on action IDs follows from their nature. An action ID in Falcon Fusion is a hex value, and live API search is the only way to discover it. Claude therefore looks up real IDs from the live API when building a workflow.

Local validation changes when an error appears. The listing says that checking the YAML before import catches errors that would otherwise surface only at deploy time. The standard used for validation is the Charlotte JSON schema.

These safeguards sit at specific points in the sequence that the listing describes. The hook acts before any work begins. Claude then discovers the action IDs and authors the workflow YAML with correct schema and CEL expressions. Validation follows, and after it Claude imports the workflow to the user's CID, the destination for the import. Release of the workflow and the triggering of its execution come last.